`claude_code.session.count` and `claude_code.code_edit_tool.decision` are two of the additional Claude Code telemetry metrics listed in the Claude Code ROI guide in the anthropics/claude-code-monitoring-guide repository. The first records the number of CLI sessions started and is used to track overall tool adoption and usage frequency. The second records permission decisions for the code editing tool and is used to monitor how often developers accept or reject suggested changes.